**Claude Tag already stores my Google key. Why must I resend it just to edit `scope`?**

Changing a setting in `auth`, such as `scope` or `token_endpoint`, requires the secret in the same update. Without it, the Claude Tag API (beta, Claude Enterprise organizations only) returns `400` with `credential_auth_required`. The secret is `key` for `gcp_service_account_key` and `private_key` for `oauth2_jwt_bearer`, and what you send replaces the stored one.

```json
{
  "auth": {
    "type": "gcp_service_account_key",
    "key": "YOUR_KEY_FILE_TEXT",
    "scope": "https://www.googleapis.com/auth/devstorage.read_only"
  }
}
```

For these two types, only the fields you send in `auth` change, so an existing `subject` stays. Sending `null` resets an optional field.